The developer of a chess commentary bot wants short remarks after each move. His settings screen has a switch labeled "reasoning off," and he wonders what it should send when the bot runs on Claude Opus 5.6.

On that model, no setting does this. The Claude API has a group of models that always use adaptive thinking, the mode in which Claude determines when and how much to think, and it can't be turned off:

* Claude Fable 5.2 (`claude-fable-5-2`)
* Claude Mythos 5.2 (`claude-mythos-5-2`)
* Claude Opus 5.6 (`claude-opus-5-6`)
* Claude Opus 5.5 (`claude-opus-5-5`)
* Claude Sonnet 5.6 (`claude-sonnet-5-6`)
* Claude Fable 5.1 (`claude-fable-5-1`)
* Claude Mythos 5.1 (`claude-mythos-5-1`)
* Claude Fable 5 (`claude-fable-5`)
* Claude Mythos 5 (`claude-mythos-5`)

He hides the switch for these nine models. To get the least thinking from Claude Opus 5.6, he sets the `effort` parameter with `output_config: {"effort": "low"}`.